Who does what when a company adopts the beta Enterprise Frontier Safeguards on Claude Models on Google Cloud (Anthropic managed)? Reviewing Safety Cases falls to the company's reviewers. Claude Console tasks (connecting the bucket, enabling the feature workspace by workspace, attaching any key) belong to an Organization Admin. Producing the Google Cloud Storage bucket and a key, and granting Anthropic access, is done by a cloud admin, who runs a setup file obtained from the Claude Console.